**Claude's role inside Major**

Major, the enterprise app-building platform listed on the Claude Marketplace, uses Claude in two places. Claude powers Major's builder, and it also powers Major's agents. According to the listing, Claude does this work with three kinds of company material: the company's data, its documents, and the systems that the company already uses. The listing's label, "Powered by Claude", reflects this arrangement.